Documents kept in Downloads, Documents or Dropbox may be out of reach for a project-scoped plugin, which can read only files in the current directory. For that reason Claude gives a single heads-up when it notices the working directory is inside a project, and asks whether the user wants to carry on, moving files into that folder, or pause and reinstall user-scoped following QUICKSTART.md. Nothing is said when the working directory is the user's home directory. This is the install scope check in the `cold-start-interview` skill of legal-builder-hub, a plugin in anthropics/claude-for-legal.